Two products share one developer at a small events company: a ticket-page generator moving from Claude Sonnet 4.6 to Claude Sonnet 5, and an event-planning agent on Claude Opus 4.8 that hands venue searches to helper agents. She would like a single review checklist for both prompts.

The two model-specific prompting guides overlap enough to allow it. "Prompting Claude Sonnet 5" describes differences from Claude Sonnet 4.6 in response length, effort and thinking-depth calibration, tool use triggering, literal instruction following, and design and frontend defaults. "Prompting Claude Opus 4.8" addresses those same five areas and adds subagent control.

Her checklist therefore has five shared rows and a sixth, subagent control, for the Claude Opus 4.8 planning agent. She still reads each model's own guide, since each describes where that single model behaves differently. For the ticket pages, design and frontend defaults is the closest topic.